**Giving one department its own Inference hooks rule**

To treat one department's requests differently, an AI security server needs the user's group names, whether an identity provider provisioned the groups or they were created in claude.ai. Two cautions apply to name matching. Several groups can share a name, so the rule reaches all of them, and a rename ends the match for that group. The names come from the `name` of each object in `actor.groups`, where an empty list shows no membership. Inference hooks are limited to Claude Enterprise organizations.